# Scenario: the server team ships a change mid-conversation

A support assistant runs on the Claude Messages API with the MCP connector (beta). It reaches a ticketing system through a remote Model Context Protocol (MCP) server that another team maintains, and it sends the `mcp-client-2025-11-20` beta header.

**What happens.** A user is several turns into a conversation when the other team deploys a version of the server with a reworded tool and a new one. Nothing prevents this: an MCP server may change its tools at any time. The assistant's tool list isn't pinned, so the tools Claude receives can differ from those of earlier turns. When an unpinned list changes, the next request can fail the prefix check on thinking blocks and come back as a 400 error.

**Why this header offers no protection.** `mcp-client-2025-11-20` doesn't support pinned tool lists. Two other versions do: `mcp-client-2026-09-15` and `mcp-client-2026-11-21`. Under either one, the API records the list each server returns and lets you pin it, so a deployment on the server side doesn't alter what Claude receives partway through a conversation.

**What the assistant team changes.**

1. It replaces the header with `mcp-client-2026-09-15`, after confirming that its platform accepts it. The ticketing tools return no images, and images are what `mcp-client-2026-11-21` would add.
2. It stops stripping unfamiliar blocks from stored history. The response now starts with an `mcp_tool_listing` block when the API asks the server for its tools, and that assistant message has to go back unchanged.
3. It sends the same MCP header on every later turn.

With steps 2 and 3 in place, the API works from the recorded list and doesn't ask the server again.